**Values for `media_type` in a Claude image block**

`media_type` is the field of a `base64` image source that states the format of the encoded picture in a Claude Messages API request. The API supports four image media types: `image/jpeg`, `image/png`, `image/gif`, and `image/webp`. In this Python fragment, `image_data` is the base64 string of a WebP picture:

```python
{
    "type": "image",
    "source": {
        "type": "base64",
        "media_type": "image/webp",
        "data": image_data,
    },
}
```